**Xero user. What does month-end-prep treat as "needs attention" in my books?**

Unreconciled bank lines. In the month-end-prep skill of Anthropic's small-business plugin, each ledger has its own attention signal, the marker that tells Claude which items need a look before the month closes, and for Xero that signal is the bank lines that haven't been reconciled. QuickBooks, by comparison, is flagged on uncategorized lines and its Needs Review flag. Xero counts as a ledger of record in the skill, so it can hold the books being closed. It also has its own register shape: where QuickBooks supplies a transaction list, the Xero register consists of bills, invoices and the bank queue. Both the register definition and the signal are mapped in `reference/xero-reconcile.md`.